Luis notices that his Model Context Protocol (MCP) client is chatty at startup. After listing a server's workflows, it makes one extra lookup per workflow, assuming the list holds only summaries.

Those lookups are unnecessary under the MCP Skills extension (`io.modelcontextprotocol/skills`). Every entry that `skills/list` returns is complete, so clients do not need `skills/get` for additional metadata. An entry has three fields:

- `uri` is the resource URI of the skill's `SKILL.md` instruction file, such as `skill://code-review/SKILL.md`.
- `frontmatter` holds all YAML frontmatter fields, unchanged, including `name` and `description`.
- `resources` is the complete file manifest, or the string `"dynamic"` for generated content.

Luis can build his workflow menu straight from the listing and drop the follow-up calls. His parser has to accept both forms of `resources`: an array of files and the value `"dynamic"`.